**How do I tell whether a task is blocking or running in the background, and will I get another `task_started` if it switches? TypeScript Agent SDK.**

Read `is_backgrounded` on `SDKTaskStartedMessage`, available on Agent SDK v0.3.238 or later. Claude Code sets it for `"local_agent"` and `"local_bash"` tasks. A value of `true` marks a background task. A value of `false` marks a foreground task, whose launching tool call remains blocked until the task finishes or moves to the background.

You won't receive a second `task_started` when a foreground task is backgrounded later. The new value comes in the `patch` of a `task_updated` message. Resumed subagents always show `is_backgrounded: true`, since Claude Code runs all of them in the background.